**Does silence mean I'm still in the queue?**

*I applied for free API credits through Anthropic's External Researcher Access Program, and a couple of monthly reviews have gone by. I've been assuming no news means my application is still pending and that a rejection email would arrive if it were a no. Is that how it works?*

It works the other way around. Anthropic evaluates submissions on the first Monday of each month and promptly notifies the applicants it approves after that evaluation. Unapproved submissions don't receive individual responses, so don't wait for a rejection email. Not hearing back means your application has not been approved. If significant time has passed since you first applied, you may submit a new application with updated information about your research.